**Q: Design review tomorrow: manual fallback credit handling, or one of the built-in fallbacks? How do I choose?**

Ask whether you need custom logic. Fallback credit is a Messages API beta (`fallback-credit-2026-07-01`) that cuts the cost of retrying a refused Claude request on another model. Redeeming its token yourself fits when:

- your application has its own retry code for refusals,
- you cache long conversations or system prompts, or
- you want the second model to continue an answer instead of restarting it.

If you have no need for custom logic, pick server-side fallback or client-side fallback. Each applies the credit on your behalf, so you keep the saving without managing tokens. Don't combine a manual redemption with `fallbacks`, because a retry that sends the token can't set that parameter.